A 404 error from a per-model lookup of Claude organization rate limits means that the model string sent belongs to no rate limit group. Because any model an organization can access resolves to its group, the things to check are the string itself and whether the organization has access to that model. The string in question is the value of the `model` query parameter on the Rate Limits API organization endpoint, `/v1/organizations/rate_limits`.